Novelists who use a manuscript-editing tool tend to ask a question, go rewrite a scene, and return twenty minutes later. The tool's fast model consults a stronger one on story structure, and the developer notices that the stronger model's prompt is never cached.

That is the default for the Claude API's advisor tool (beta). The advisor, the higher-intelligence model that the executor consults for planning, has its own prompt, and that prompt is not cached when `caching` is omitted from the tool definition. The optional `caching` field has the same shape as a cache breakpoint, such as `"caching": {"type": "ephemeral", "ttl": "5m"}`. Its `ttl`, the cache entry's lifetime, is `"5m"` (the default) or `"1h"`.

Gaps of twenty minutes outlast the default, so the developer picks the hour:

```json
{
  "type": "advisor_20260301",
  "name": "advisor",
  "model": "claude-opus-5-5",
  "caching": {"type": "ephemeral", "ttl": "1h"}
}
```